Two engineers at a greenhouse automation company disagree about where to build their crop-planning agent. One wants to call Anthropic directly. The other points out that the rest of their stack lives on Google Cloud. Both assume the choice decides whether they get a finished release or a preview.

For Claude Managed Agents, it doesn't. Managed Agents keeps an agent's work in stateful sessions that report activity as events, and it has beta status on every platform that offers it:

- Claude API
- Amazon Bedrock
- Claude Platform on AWS
- Claude Models on Google Cloud (Anthropic managed)

The first engineer's route is the Claude API, and the second's is Claude Models on Google Cloud (Anthropic managed). Managed Agents is offered in beta on both, and its beta header is `managed-agents-2026-04-01`.